`token_endpoint`, `registration_endpoint`, and `issuer` use the tunnel hostname of the authorization server's route in split metadata, the Claude Enterprise method that edits OAuth documents for an MCP tunnel. Any revocation or userinfo endpoint goes there as well, since these are Claude's entries. `authorization_endpoint` needs a hostname that browsers can reach.

```json
{
  "issuer": "https://auth.abc123.tunnel.anthropic.com",
  "authorization_endpoint": "https://sso.example.corp/authorize",
  "token_endpoint": "https://auth.abc123.tunnel.anthropic.com/oauth/token",
  "registration_endpoint": "https://auth.abc123.tunnel.anthropic.com/oauth/register",
  "code_challenge_methods_supported": ["S256"]
}
```